Priya maintains a support assistant for a bicycle shop, and the memory store it relies on has grown untidy after months of customer conversations. She wants a cleaner version built from those past sessions without holding a request open while the work happens.

The Claude API's beta Dreams feature does this job. A dream is an asynchronous job that uses past sessions to produce a reorganized version of a memory store. Priya starts one with this call:

```
POST /v1/dreams
```

The response does not contain the finished result. It returns the dream itself, which Priya then polls until the result is ready. Because the job is asynchronous, her code creates the dream, keeps what comes back, and checks on it again later.